**Worked example: totalling Claude tokens from OpenTelemetry spans**

A team has Claude SDK tracing turned on and has also registered a Console telemetry destination, the endpoint to which the Claude API sends its own server-side spans. Both features are in beta. Their dashboard sums `gen_ai.usage.*` attributes over every span in a trace, and the totals look far too high.

*One Messages API request.* Suppose the request involved a single model run that used 1,200 tokens. Three spans report that usage: the SDK's CLIENT span, the API's SERVER span, and the `anthropic.model_request` span under the SERVER span. An unfiltered sum gives 3,600.

*Separating the sources.* The CLIENT and SERVER spans are both called `anthropic.messages.create` and share one `anthropic.request.id`, so the name cannot serve as a filter. Kind and service can: SERVER spans come from `service.name` `claude-platform`, while CLIENT spans carry the team's own service name.

*The corrected sum.* Pick the SERVER spans or their `anthropic.model_request` children, never both, and do not stack either on the CLIENT span. The result is 1,200. If context compaction ran, an `anthropic.compaction` span has its own usage and gets added.

*A Managed Agents session.* Here the total is the sum of the `anthropic.model_request` spans and the `anthropic.session.outcome_evaluation` spans, the latter appearing when outcomes are used. Turn spans (`anthropic.session.turn`) hold no usage attributes.

*What the number is good for.* The corrected figure suits a cost view but not an invoice. API spans are delivered at least once, which produces duplicates, and spans are lost when a destination is disabled or a trace is unsampled. Accounting belongs to the Usage and Cost API, and the dashboard should be reconciled against it.